**`"result": "deny"` and its effects on the session**

`"result": "deny"` in a `user.tool_confirmation` event rejects a paused tool call in Claude Managed Agents (beta). The tool does not run. The agent gets a tool result stating that the call was rejected, and that result includes your `deny_message`, for example "Do not create issues in the production project. Use the staging project." A denial counts as resolving the call, and the session continues once every blocking call has been resolved.